**Q: My app mixes custom tools with Claude's desktop control. Looking at a `tool_use` block, how can I tell it belongs to the desktop, given that `name` just says `left_click`?**

Check the `toolset_name` field. A call to the computer use toolset, `computer_toolset_20260801`, is a `tool_use` block whose `name` is the individual member tool and which carries `"toolset_name": "computer"`. A block from a `claude-opus-5-6` response looks like this:

```json
{
  "type": "tool_use",
  "id": "toolu_01WkoTUvSHDzTBu2xnGk8Ep8",
  "name": "left_click",
  "toolset_name": "computer",
  "input": { "coordinate": [512, 742] }
}
```

Route on `toolset_name`, then dispatch on `name`. Be ready for several such blocks in a single turn, for instance a `left_click` followed by a `screenshot`. That often happens with this toolset and is called a batch action. Run the calls in order and return one `tool_result` block for each `tool_use` block.